**Mapping environment kinds to compliance feed names**

The names used for environments elsewhere differ from those in the Claude Compliance API feed (`GET /v1/compliance/activities`). A self-hosted environment on the customer's own infrastructure, type `self_hosted` in the Claude API, shows up in an activity's `config` as `byoc`. An Anthropic-hosted environment, type `cloud` in the Claude API or a cloud environment in Claude Code, shows up as `anthropic_cloud`. An environment standing for a customer-run machine, a laptop for example, has the config type `bridge`.